**Forum answer: "How do I diff a memory against its previous text?"**

> My agent keeps `/notes/style.md` in a Claude Managed Agents memory store. I want a diff between the current text and the one before. Is there an argument on `memories.retrieve` for an older state? I'm using the Python SDK.

`memories.retrieve` will not give you that. It always returns the current head, meaning the memory as it stands now. Older states come from the version endpoints. Each mutation of a memory creates an immutable snapshot called a memory version (`memver_...`), and these accumulate for the lifetime of the parent memory. They exist so that you can audit changes and roll back.

Begin by listing the history of that one file. Passing `memory_id` leaves out the other memories in the store:

```python
for v in client.beta.memory_stores.memory_versions.list(store.id, memory_id=mem.id):
    print(f"{v.id}: {v.operation}")
```

This prints IDs and operations with the newest first. No text comes with it, because the version list defaults to metadata only. You have two routes to the text.

The first asks the list for it:

```python
history = list(client.beta.memory_stores.memory_versions.list(
    store.id, memory_id=mem.id, view="full",
))
new_text, old_text = history[0].content, history[1].content
```

The second picks one ID from the metadata listing and fetches that version:

```python
version = client.beta.memory_stores.memory_versions.retrieve(
    version_id, memory_store_id=store.id
)
old_text = version.content
```

Use the first when you want to compare many versions and the second when you already know which one matters. Check that the history holds at least two versions before you index into it. Also allow for a version without text, since redaction clears `content`.

Memory stores are in public beta. If `client.beta.memory_stores` is missing, upgrade to the latest SDK release.